**Worked example: from a first check to daily monitoring with Atlan's AEO Skills plugin**

Suppose a site owner wants to know how their own website fares in ChatGPT, Claude, Perplexity, Gemini and Google AI Overviews. Atlan's Claude marketplace plugin "AEO Skills: AI Visibility Audit and Reports" is built for that question. Its AEO (answer engine optimization) audit covers whether those services can reach and read the pages, whether they cite the site or name the brand, and what to improve for readers. The order below is one possible way to use four of its skills, each as described in the plugin's listing.

**Step 1: check crawler access.** The owner asks whether AI can crawl the site. The `ai-crawler-check` skill determines which AI crawlers the robots.txt file allows, with GPTBot, ClaudeBot and PerplexityBot as examples, and supplies the lines to change.

**Step 2: audit a page.** Next, the owner requests an AEO audit of one page. The `aeo-audit` skill works on a single page of the owner's own site and reports whether AI search can reach and read it, whether it answers its question, and what could be improved.

**Step 3: set up tracking.** Wanting to monitor AI search over time, the owner turns to `ai-visibility-setup`. This skill builds a watchlist of pages and questions and arranges reminders and a schedule. The owner may add Search Console or GA4 data or leave it out.

**Step 4: read the daily report.** The `daily-ai-visibility-report` skill rechecks the watched pages for blocked AI crawlers, noindex tags and weak answers. It states what changed and names one thing to improve.